# Reading a remote session transcript through the Compliance API

Remote sessions include the sessions that users run in the cloud in Anthropic-managed environments, such as Cowork sessions with the `product_surface` value `cowork_remote`. Claude Enterprise organizations can read the transcript of one such session from the Compliance API's messages endpoint, `GET /v1/compliance/apps/sessions/remote/{session_id}/messages`. The call authenticates with a Compliance Access Key that has the `read:compliance_user_data` scope:

```bash
curl --fail-with-body -sS \
  "https://api.anthropic.com/v1/compliance/apps/sessions/remote/cse_01WpQrStUvXyZaBcDeFgHjK6/messages" \
  -H "x-api-key: $ANTHROPIC_COMPLIANCE_ACCESS_KEY" \
  -H "anthropic-version: 2026-10-21"
```

The transcript holds the user prompts, the assistant responses, and the tool calls with their results. Thinking blocks and images are left out. The record is also partial in another way: some messages that Claude received do not appear, and a message with the role `user` was not necessarily written by a person.

Three top-level fields make up the response. `session` is an envelope of metadata about the session, `data` is the paginated array of messages, and `next_page` drives pagination. In the envelope, `user.email_address`, `started_by_user`, and `claude_project_id` are always `null` on this endpoint, whatever the session's real values are, and the remote session list endpoint (`/v1/compliance/apps/sessions/remote`) supplies them. The envelope's `scheduled_task_id` matches the value that the list gives.

Every entry in `data` has an `id`, a `created_at` time, a `role` of `user` or `assistant`, and a `content` array whose blocks are of type `text`, `tool_use`, or `tool_result`. If the API cannot return a message's content at all, for example because the content exceeds size bounds, the message has `content_unavailable` set to `true`.